An e-reader app's maintainer scans agent replies with a regular expression, hunting for a file path that signals which tests to run. It breaks whenever the wording shifts.

A custom tool in Claude Managed Agents gives the agent a structured way to make that request. Its entry in the agent's `tools` list declares `"type": "custom"`, a `name`, a `description` and an `input_schema`, a JSON Schema describing the arguments. In the Python SDK:

```python
{
    "type": "custom",
    "name": "run_tests",
    "description": "Run the test suite",
    "input_schema": {
        "type": "object",
        "properties": {
            "test_path": {"type": "string", "description": "Path to test file"}
        },
        "required": ["test_path"],
    },
    "permission_policy": {"type": "auto"},
}
```

The schema makes `test_path` a required string. When the agent invokes the tool, the session's stream emits an `agent.custom_tool_use` event whose `name` and `input` hold the tool name and arguments, so the regular expression is no longer needed.